Four wishes sit on the whiteboard for a game modding agent that opens script files and searches the web for engine notes: start trimming sooner, hold on to the latest few file reads, make each trim sizable, and leave the search findings alone.

Each wish maps to one option of tool result clearing (`clear_tool_uses_20250919`), a strategy in the Claude API's context editing beta:

- `trigger` is the threshold that starts clearing when exceeded.
- `keep` is how many tool uses remain afterward.
- `clear_at_least`, which is optional, is the minimum number of tokens to clear.
- `exclude_tools` lists tools that are excluded from clearing.

These go into the edit sent through Python's `client.beta.messages.create(...)`:

```python
betas=["context-management-2025-06-27"],
context_management={
    "edits": [
        {
            "type": "clear_tool_uses_20250919",
            "trigger": {"type": "input_tokens", "value": 30000},
            "keep": {"type": "tool_uses", "value": 3},
            "clear_at_least": {"type": "input_tokens", "value": 5000},
            "exclude_tools": ["web_search"],
        }
    ]
},
```